**Typed notifications in the email agent**

Marking a notification as a warning, an error, a success or plain information is possible from a component in the anthropics/claude-agent-sdk-demos email agent, as its TypeScript design specifies. The four accepted values are `'info'`, `'success'`, `'warning'` and `'error'`, given as an optional second argument to `ComponentContext.notify`. An action handler has no such argument, because `ActionContext.notify` is declared with a single `message` string parameter.

```typescript
context.notify('Expense saved', 'success'); // context is a ComponentContext
context.notify('Expense saved');            // context is an ActionContext
```